Suppose a teammate disables the KMS (key management service) key that your Claude API organization uses as a customer-managed encryption key, or removes Anthropic's access to it. The KMS then keeps turning Anthropic away, and the organization webhook event for that condition is `external_key.failed`. When Anthropic later uses the key successfully, having already sent the failure, the matching event is `external_key.recovered`. Both names start with `external_key` because "external key" is the Admin API's term for these keys. Organization webhooks are in beta, with the header `webhooks-2026-10-07`.